**Q: I've used the AWS SDK plenty. How does the Zoom plugin's sample push a recording into S3, and what metadata does it tag?**

The S3 example in the Zoom plugin's Recording Download Pipeline (anthropics/knowledge-work-plugins) creates an `S3Client` from `@aws-sdk/client-s3` as `s3` and streams the Zoom download through the `Upload` class from `@aws-sdk/lib-storage`, which does multipart upload for large files. It derives `ContentType` from the file extension, attaches `meeting-uuid`, `file-type` and `recording-start` as object metadata, and awaits `upload.done()`. Here `response.data` is the axios download stream and `key` is the object path.

```javascript
const upload = new Upload({
  client: s3,
  params: {
    Bucket: 'your-recordings-bucket',
    Key: key,
    Body: response.data,
    ContentType: getContentType(file.file_extension),
    Metadata: {
      'meeting-uuid': meetingUuid,
      'file-type': file.file_type,
      'recording-start': file.recording_start
    }
  }
});

await upload.done();
```